**Q: Porting a curl script to the Anthropic C# SDK. The JSON had `stop_reason` and `output_tokens`; what are those called on the response object?**

Convert each wire field name to PascalCase and you have the C# property. The Claude API's `stop_reason` is `response.StopReason`, and `output_tokens` is `response.Usage.OutputTokens`:

```csharp
Console.WriteLine(response.StopReason);
Console.WriteLine(response.Usage.OutputTokens);
```

Don't try to confirm this by running `strings` on `Anthropic.dll` and searching for the snake_case spelling. That search comes back empty because the wire-format names are stored in the DLL differently, so an empty result says nothing about whether the SDK exposes the field. When you already know the JSON name from the API docs, write its PascalCase form and compile.